**Filling the wait while Claude works on a hard question**

Users waiting on a difficult question can be given something to read before the reply appears. A Claude API application does this by streaming thinking summaries: it sets `"display": "summarized"` within `thinking`, shows the summary of Claude's reasoning when it comes in, and follows with the answer. Because summaries on Claude Opus 5.6 and Claude Sonnet 5.6 land after the reasoning finishes, two beta options help there. An estimated token count shows progress. Thinking titles show what Claude is working on in place of summaries; they use `"titles"` with the `thinking-display-titles-2026-12-01` beta, reach streaming requests only, and don't appear on every block.